**Why does the Compliance API hand me `next_page` for groups but `last_id` for activities?**

It has two pagination schemes, chosen by endpoint family.

Cursor pagination takes `after_id` or `before_id` and returns `first_id` and `last_id`. Activities use it (newest first), and so do chats and chat messages (oldest first).

Page-token pagination takes `page` and returns `next_page`. It covers organizations, projects, project attachments, users, roles, role permissions, groups, and group members, each with an endpoint-specific sort order. Local and remote sessions (newest first) and session messages (oldest first by default) use page tokens as well.

Files follow neither scheme. They don't paginate, and you retrieve each one individually by ID.